Teams building on either the Claude API or Claude Platform on AWS can be notified of major agent session changes without polling. The API that supplies this on both platforms is the Managed Agents API, and the feature is Claude Managed Agents webhooks. Those two platforms make up the supported list. On each one the Managed Agents API is in beta for all models.